**Q: Where do I subscribe to the event for a customer cutting off our billing link? Couldn't find it in the Claude Console.**

Anthropic doesn't tell you when that happens. A Linked billing customer can unlink your app at any time on their Linked platforms page, and your product has to decide when it finds out. There are three moments to pick from:

- **When a request is refused:** find the cause of the refusal, then check whether the customer is still linked.
- **Before you bill:** check when the customer starts something in your product that bills them.
- **On a schedule:** check every customer.

The status check is a Claude API call to `GET /v1/user_profiles/{id}`. Linked billing is part of Claude Platform OAuth, a Beta Service that can change and might not be suitable for production use.